**`cache_creation_input_tokens` on later turns of the four-breakpoint Claude pattern**

`cache_creation_input_tokens` covers only the new conversation segment on follow-up Claude Messages API requests: the new user message plus the previous assistant turn. This holds when the request merely adds a user message and moves the fourth `cache_control` breakpoint onto it, with the other three still on tools, instructions and RAG documents (retrieved knowledge base text). Everything cached earlier, meaning those three segments and the previous conversation, is counted in `cache_read_input_tokens`. `input_tokens` remains near 0.